A contractor reviewing a small startup's Zoom App notices that its sign-in code generates a random secret string and passes it to the browser. He wants to know whether that is acceptable, and whether the step can be dropped for the popup sign-in.

The Zoom Apps SDK OAuth reference in the Zoom plugin (in Anthropic's knowledge-work-plugins repository) answers both questions. It states that all Zoom Apps OAuth must use PKCE, short for Proof Key for Code Exchange, so the step is required for the web-based redirect, In-Client OAuth and third-party flows alike. PKCE involves two values: a random verifier and a challenge derived from it by SHA-256 hashing. The verifier is stored server-side and never exposed to the client. The challenge is the value sent with the authorization request. The contractor's fix is to keep the verifier on the backend and send the browser only the challenge.